**Diagnosing small losses after folding a subagent**

Four causes usually explain a near-tie or a handful of lost tasks after a subagent is replaced by a skill and tools. The main agent may be using a newly gained tool on a neighbouring domain's question, a tool may give back too little, a rule may have been lost, or the skill's description may fail to trigger loading. For wording problems, `/claude-api hillclimb` is able to iterate on skill and tool descriptions against the eval. A fix needs the person's agreement, then runs as the following variant. This diagnosis comes from Anthropic's single-agent-loop-kit.